Searching the repository of a fitness-class scheduling assistant turns up `claude-opus-4-5` in eleven files. The maintainer wants to know how long that model will last when it's reached through AWS, and dreads editing each call site by hand.

Claude Opus 4.5 (`claude-opus-4-5`) is deprecated on Claude Platform on AWS. The platform follows the first-party Claude API's lifecycle schedule, so the deprecation and retirement dates Anthropic publishes under Model deprecations are the ones that apply to this project.

For the edits, Claude Code can migrate the code to a newer model. The maintainer enters this in Claude Code:

```text
/claude-api migrate this project to the latest Claude Opus model
```

If the project moves to Claude Opus 5.6 (`claude-opus-5-6`) and the organization has a Zero Data Retention (ZDR) arrangement, it should check that ZDR applies to that model before calling it.